A team notices that an agent was archived last week and wonders why its Claude Managed Agents webhook handler never heard about it. The endpoint was not subscribed to `agent.archived` then. Ticking that type in the Console today covers future archivals only, and the earlier event will never arrive. The outcome would match if the endpoint had been subscribed but disabled at the time, since re-enabling it replays nothing. Subscriptions are evaluated at emission, with no backfill, so each type should be added ahead of need.